**Q: Getting a 400 when adding a service account to an old workspace. Does archiving affect this?**

Yes. The Claude API's Create Service Account Workspace Member endpoint, `POST /v1/organizations/workspaces/{workspace_id}/service_accounts`, returns HTTP 400 when the workspace named by `workspace_id` is archived. If your old workspace has been archived, that explains the response.

Archiving matters on the other side of the request too. An archived service account cannot be added to a workspace, and a request whose `service_account_id` refers to one is rejected. When a call fails, check two things: whether the workspace in the path is archived, and whether the service account in the body is archived. The endpoint can also return the general HTTP errors that apply to any method, so read the response body if neither is archived.